An internal usage meter at a documentary research service multiplies every request's tokens by the price of Claude Fable 5.2 (`claude-fable-5-2`). Since the team added Claude Opus 4.8 as a backup for declined questions, the meter's assumption no longer holds.

The backup is the Claude API's server-side `fallbacks` parameter (beta header `server-side-fallback-2026-07-01`), which re-runs a request on another model within the same call after a policy decline. Its billing has three parts:

- The rescue is priced at the fallback model's own rates, here those of `claude-opus-4-8`.
- Cache repricing is applied automatically, so the app does nothing to trigger it.
- A decline that happens mid-stream is still billed at normal rates.

A request that began producing output, was declined and was then rescued thus needs both charges in the meter. A decline before any output is a separate case, covered in Anthropic's "How refusals are billed" guidance.